**I expected compaction to shrink my threaded requests, but the helper keeps sending everything. Bug?**

It's expected behavior. On the Claude API, Claude Platform on AWS, and Claude in Microsoft Foundry, a message thread (beta) accepts one form of the `compact_20260112` edit, which summarizes the conversation at a token threshold. Once a response has `stop_reason: "compaction"`, the SDK thread helper's next turn receives a 404 error. The helper then either replays the full conversation, compaction block included, in a new create request, or stops using `thread`.

Because that replay has messages ahead of the block, the API might not store it. If it doesn't, the helper replays on every turn or stops using `thread`. To send only the summary, start a new thread yourself from the helper's params.